To keep onboarding small, the team behind a fitness-coaching app would rather represent the entire app with a single identity than create one per gym chain. A developer suggests making a few test profiles first and settling the design later. The app calls Claude through Claude Platform on AWS.

In Enterprise Frontier Safeguards (EFS), those identities are user profiles, and user profile calls are part of onboarding a customer. The design the team prefers is one user profile for the whole application. On Claude Platform on AWS and Claude Models on Google Cloud (Anthropic managed), a company that wants this arrangement asks its Anthropic account team before it creates any user profiles.

"Any" includes the trial ones the developer proposed. The team sends its question to the account team first and creates no profiles in the meantime.